**Q: I handle the back office at our firm and spend a lot of time keying in entries. What would the freee plugin for Claude actually let me do, and do I need to learn special commands?**

According to its Claude marketplace listing, the freee plugin lets you do three kinds of work: draft journal entries, automate data registration, and get instant analysis of your business data. The listing describes the method as natural conversation, with tasks done "by simply describing what you need," so the stated approach is to tell Claude the task in ordinary words. It sums up the aim as turning everyday back-office tasks into conversations. These are the listing's own claims about the plugin, and the same page notes that Anthropic cannot verify that a developer's tools will work as intended.